# Planning a Skill's Reusable Contents

A skill is a modular, self-contained package that extends Claude's capabilities. It consists of a required SKILL.md file and optional bundled resources of three kinds: scripts (executable code), references (documentation loaded into context as needed) and assets (files used in output, such as templates). The skill-creator skill, part of the financial-analysis vertical plugin in Anthropic's financial-services repository, devotes Step 2 of its creation process to deciding which of these resources a new skill should carry.

The method starts from concrete examples of how the skill will be used. Each example is analyzed twice: first by considering how to execute it from scratch, and then by identifying which scripts, references and assets would help when the same workflow runs repeatedly. The step ends with a list of reusable resources to include.

Three cases in the skill-creator skill show the analysis at work, one for each kind of resource.

A `pdf-editor` skill handles queries like "Help me rotate this PDF." Rotating a PDF means re-writing the same code each time, so a `scripts/rotate_pdf.py` script belongs in the skill.

A `frontend-webapp-builder` skill answers requests like "Build me a todo app" or "Build me a dashboard to track my steps." A frontend webapp needs the same boilerplate HTML/React on every occasion, which calls for an `assets/hello-world/` template holding those project files.

A `big-query` skill takes questions like "How many users have logged in today?" Querying BigQuery involves re-discovering the table schemas and relationships each time, so a `references/schema.md` file documenting the schemas is worth storing.